One function can fetch several differently shaped National Weather Service responses in the Go Model Context Protocol (MCP) weather server, because the caller chooses the type `T` that the JSON body is decoded into. Each call makes a GET request via `http.NewRequestWithContext`, attaches a `User-Agent` header and `Accept: application/geo+json`, and goes out through `http.DefaultClient`. That generic function is `func makeNWSRequest[T any](ctx context.Context, url string) (*T, error)`, and a call names the target struct in brackets:

```go
pointsData, err := makeNWSRequest[PointsResponse](ctx, pointsURL)
```